**Side by side: two patterns for using Claude's thinking**

Thinking, the Claude API feature that lets Claude reason through a problem before answering, supports applications with quite different goals. Two example patterns show the range. Both can be built on a model that supports thinking, such as Claude Opus 5.5.

| | Streaming thinking summaries | Agent that thinks across tool calls |
| --- | --- | --- |
| Kind of pattern | User interface | Agent loop |
| What happens | The summary is displayed as it arrives, then the answer | Claude reasons between one tool call and the next |
| Main concern | What the reader sees, and in which order | Keeping the reasoning from turn to turn |
| Typical case | A screen where someone is waiting for a reply | A small inventory agent |

The first pattern is about delivery. The application puts a condensed account of the reasoning on screen first and presents the answer once it follows.

The second is about continuity. A tool call is Claude's request for the application to run a function. Because thinking can take place between such calls, the agent is able to consider each step as it goes, and it can carry that reasoning into later turns.

Both depend on the same objects: the thinking and redacted thinking blocks in a response. Those blocks can be streamed, which the summary display needs, and they can be sent back to the API, which matters for the agent.

Costs are counted the same way in each. Thinking tokens are billed as output whether or not they are shown, and blocks that remain in the context on later turns are billed as input.